`Bash(curl *)` is a Claude Code permission rule that an organization can place in the deny list of its server-managed settings, the central configuration for Claude for Teams and Claude for Enterprise:

```json
{
  "permissions": {
    "deny": ["Bash(curl *)"]
  }
}
```

The rule matches `curl` as Claude writes it, so it misses `sh -c 'curl …'`. Network enforcement that doesn't depend on the command text calls for adding a sandbox block with `allowManagedDomainsOnly`.